**Q: How often should I check on a running MCP task? I don't want to hammer the server.**

Look for `pollFrequency` in the `tasks/get` response. Model Context Protocol proposal SEP-1686 (Tasks, created 2025-10-20) lets the receiver, the party executing the task, include this value in milliseconds to suggest a polling interval, and requestors SHOULD respect it when it is provided. This result suggests a check every 5 seconds:

```json
"result": {
  "taskId": "786512e2-9e0d-44bd-8f29-789f320fe840",
  "keepAlive": 30000,
  "pollFrequency": 5000,
  "status": "submitted",
  "_meta": {
    "modelcontextprotocol.io/related-task": {
      "taskId": "786512e2-9e0d-44bd-8f29-789f320fe840"
    }
  }
}
```

Including it is optional (a MAY), so your code has to handle responses without it. SEP-1686 is preserved as a historical record of the experimental tasks feature in the `2025-11-25` specification.